Sleeping a flat ten seconds after every "too many requests" response was the quick fix in a pet-insurance startup's Slack setup script. Sometimes it wasted time, and sometimes the retry failed again.

The script uses the Claude Tag API (beta, Claude Enterprise organizations only) to manage Claude Tag in Slack. That API returns `429 Too Many Requests` when a request exceeds the organization's read budget (every `GET`) or its change budget (every `POST` and `DELETE`). A request to set up a channel has one more possible cause: Slack's own rate limits can produce the `429` too.

The script doesn't need to work out which cause applied. After any `429`, it reads the `retry-after` header, waits that number of seconds, and resends the request. Replacing the hard-coded ten with the header's value covers all three cases.